**Worked example: one pull request and its classifier runs**

This timeline follows `repo/change_risk`, a custom classifier in Claude Approvals (public beta, Team and Enterprise plans) that rates a change `low`, `medium`, or `high`. The policy file names it in an override:

```yaml
# .claude/approvals.yml
version: 1
rules:
  - purpose: "Two people. One is enough when the risk is low."
    paths: ["**"]
    verdict: { claude: comments, seats: 2 }
    override:
      - { if: "repo/change_risk = low", verdict: { claude: comments, seats: 1 } }
```

Naming it is required. A `repo/` classifier runs only when a matching rule mentions it in an `if`, an override's `if`, a `reuse` condition, or `advisory`.

**Monday.** The author marks the pull request ready, which can start a run. Opening it ready for review, reopening it, retargeting it, or rerunning the Claude Approvals check can do the same. Had it come from a fork, no `repo/` classifier would start until a maintainer vouched for the commit.

**Tuesday.** A push changes the diff, so another run can start. Monday's answer can still count in the cases listed under the `reuse` key, or where the push changes only covered files whose rules don't name the classifier. If Monday's run read the commit messages, any push can start another run.

**Wednesday.** A maintainer merges an edit to the classifier's `prompt.md`. The open pull request keeps its check until its next evaluation, such as a push or a rerun. That evaluation drops the earlier answer, and the classifier can run again. An edit to `def.yml` has the same effect.

**Thursday.** A change to the policy file merges. Approvals automatically evaluates some open pull requests afterward, and if this one is among them, a run can start without any action from the author.